`kubernetes/sandbox/Dockerfile` is the file in a self-hosted Claude Managed Agents release archive that you compare against when you maintain your own sandbox image on Kubernetes. At every upgrade, check your Dockerfile against the copy in the new archive, then rebuild your sandbox image and push it. Running on an outdated image can leave sessions without some features or stop them from starting.